**First numbers for a knitting-pattern assistant**

Converting a needle size is quick; regrading a cabled sweater across nine sizes is not. A knitting-pattern assistant on Claude Haiku 4.5 does both, and its developer copied one reasoning allowance from an old project without knowing whether it suits either job.

That allowance is `budget_tokens`, part of extended thinking on the Messages API. Begin near 1,024 tokens for short tasks such as the conversion, and at 16,000 or more for complex ones such as the regrade, with `max_tokens` above the budget each time. Then check the results and see what Claude actually spent. In Python:

```python
print(response.usage.output_tokens_details.thinking_tokens)
```

Adjust each number from that figure and the quality of the patterns. Bigger budgets add latency and give diminishing returns. Extended thinking is deprecated, and Claude 4.7 and later models respond to it with a 400 error.